Four things belong in the bio of every key executive profiled in an equity research initiation report: what the person's role and responsibilities are now, their earlier experience and track record, what they have accomplished at the company, and their education or credentials. Anthropic's anthropics/financial-services repository sets out this list in the report template of its initiating-coverage skill, under the heading Management & Ownership.